**Q: I want to read what the public submitted on a rulemaking. I assumed I'd need a paid subscription to get those comments through an API. True?**

No subscription is needed, though you do have to register. The source catalog for the reg-feed-watcher skill in Anthropic's regulatory-legal plugin points to the Regulations.gov JSON API:

```
https://api.regulations.gov/v4/documents
```

It covers rulemaking dockets, public comments and supporting documents. Its auth is listed as a free key, meaning a free-but-registered API key, which you get at open.gsa.gov/api/regulationsgov/. The catalog recommends Regulations.gov for docket-level tracking and for pulling comments. These URLs were verified as of May 2026, and the catalog cautions that feed URLs change.